**Code review: enabling workflows and an advisor on a Claude Managed Agents agent**

The pull request updates a research agent in Claude Managed Agents so that it can launch background workflow runs, in which many agents work in phases. The author also plans to add an advisor, a model the agent can consult in the middle of a turn. The diff contains this block:

```
multiagent: {
  type: "multiagent_20261001",
  workflows: {type: "enabled"}
}
```

**Comment 1, on the block.** This is the correct shape for turning on dynamic workflows: the type is `multiagent_20261001`, and `workflows` is an object with `type: "enabled"`. Approved as written.

**Comment 2, on the system prompt.** The diff leaves the prompt untouched. Setting up dynamic workflows also involves a line in the system prompt stating when the agent should start a run. Please add one that describes the jobs deserving a run.

**Comment 3, on the planned advisor.** The description does not say where the advisor setting will go. It belongs inside `multiagent`, in the form `advisor: {type: "enabled", model}`, with `model` set to whichever model should advise.

**Comment 4, on advisor output.** Before writing the display code, note that the advisor feature works with consultation threads and that delivery comes either as plaintext or redacted. Code that assumes plaintext every time covers only one of the two forms.

**Comment 5, on the follow-up tuning ticket.** The ticket proposes changes to cut run cost before any run has happened. The agent writes the workflow itself, so the first task on that ticket should be reading what the agent wrote.